Capabilities is the first category in the Claude Cookbooks table of recipes (GitHub repository anthropics/claude-cookbooks), and it has three entries. Classification explores techniques for classifying text and data using Claude. Retrieval Augmented Generation teaches how to enhance Claude's responses with external knowledge. Summarization presents techniques for effective text summarization with Claude.